`mcp-tunnel` has to remain part of the Helm release name when you install the Claude Enterprise MCP tunnel chart on Kubernetes. The reference command uses it for the release, the namespace and the deployment whose rollout it follows:

```bash
helm install mcp-tunnel \
  oci://us-docker.pkg.dev/anthropic-public-registry/charts/tunnel:<chart-version>@<chart-digest> \
  -n mcp-tunnel \
  -f values.yaml &&
  kubectl -n mcp-tunnel rollout status deployment/mcp-tunnel
```

When a script fills in `<chart-digest>`, write it to stop on an empty value. Given no digest, Helm installs whichever chart the registry serves.